**Which import path and fields does `betaZodTool` need? First time defining a Claude tool in TypeScript.**

Import it from `@anthropic-ai/sdk/helpers/beta/zod` in the Anthropic TypeScript SDK, with Zod 3.25.0 or higher installed. The helper defines a tool for the beta tool runner and takes one object with four fields: `name`, `description`, `inputSchema` (a Zod schema) and `run`, an async function that receives the input and returns the tool result.

```typescript
import { betaZodTool } from "@anthropic-ai/sdk/helpers/beta/zod";
import { z } from "zod";

const getWeatherTool = betaZodTool({
  name: "get_weather",
  description: "Get the current weather in a given location",
  inputSchema: z.object({
    location: z.string().describe("The city and state, e.g. San Francisco, CA")
  }),
  run: async (input) => {
    return JSON.stringify({ temperature: "20°C", condition: "Sunny" });
  }
});
```

Pass `getWeatherTool` in the `tools` array of `client.beta.messages.toolRunner(...)`.